While **Allow "Always allow" for connector tools** is off, Claude Cowork grays out the "Allow for all tasks" option in its approval dialog, even when organization-wide tool policies allow the tools. It also stops honoring always-allow preferences saved earlier for write tools, meaning connector tools that can make changes. Members approve those tools per task until the setting is turned on. Scheduled tasks aren't covered, and neither are tasks on a member's computer in Automatically approve mode, where Claude works without stopping to ask about each step. The setting belongs to Team and Enterprise plans with separate Chat and Cowork options.